**Q: I have a tool that just fetches images for my widget. Claude never needs to call it. I believe I'm supposed to hide it from Claude's tool list before submitting to the connector directory, correct?**

Correct. The `build-mcp-app` skill's directory checklist (`mcp-server-dev` plugin, anthropics/claude-plugins-official) calls these helper tools: widget-only tools such as geometry or image fetchers. It requires each of them to carry this setting:

```
_meta.ui.visibility: ["app"]
```

With that value in place, the tool doesn't appear in Claude's tool list. Your image fetcher is one of the kinds the checklist names, so it needs the setting. Helper tools are among the eight areas on the checklist, and each is a hard review criterion when you submit a remote MCP app to the Claude connector directory.